**My identity provider's JWT is mounted on disk. How do I put that path in a profile instead of an environment variable?**

Add an `identity_token` object to the `authentication` block of your Workload Identity Federation profile, `<config_dir>/configs/<profile>.json`:

```json
{
  "version": "1.0",
  "authentication": {
    "type": "oidc_federation",
    "federation_rule_id": "fdrl_...",
    "service_account_id": "svac_...",
    "identity_token": {
      "source": "file",
      "path": "/var/run/secrets/anthropic.com/token"
    }
  },
  "organization_id": "00000000-0000-0000-0000-000000000000",
  "workspace_id": "wrkspc_...",
  "base_url": "https://api.anthropic.com"
}
```

Set `source` to `file` and replace `path` with your mount location. The object is optional. If you later remove it, the Claude SDK falls back to the environment and reads `ANTHROPIC_IDENTITY_TOKEN_FILE` (a path) or `ANTHROPIC_IDENTITY_TOKEN` (the literal JWT).